Of four instruction files committed to a car-wash loyalty app's repository, the agent knows about just one when its session opens. The developer lists the paths:

```
.claude/skills/code-review/SKILL.md         found
.claude/skills/SKILL.md                     missed
.claude/skills/tools/code-review/SKILL.md   missed
skills/code-review/SKILL.md                 missed
```

Claude Managed Agents (beta) discovers skills, which are folders of agent instructions, in a mounted GitHub repository at one pattern only: `.claude/skills/<skill-name>/SKILL.md`, starting from the repository root and one directory level deep. The second file has no skill directory around it. The third is nested a level too far. The fourth is in a `skills` directory that isn't inside `.claude`.

To have all of them discovered, the developer gives each its own named folder directly under the root `.claude/skills` and then starts a new session, because the scan runs only at startup.